Client ID Metadata Document caching is a SHOULD for servers under Model Context Protocol (MCP) proposal SEP-991 (created 2025-07-07). These documents are JSON files that a server fetches from the HTTPS URL a client uses as its client_id. The server should cache what it fetched while respecting HTTP headers, and the recommended maximum cache lifetime is 24 hours. SEP-991 has Final status and stands as a historical record, so the current MCP specification should be consulted for authoritative requirements.